**Model list, Tier alias, and Max effort**

The **Model list** on the Enterprise Admin Console's **Connection** page (under **Organization settings > Desktop 3P**) sets what the `/model` command shows in Claude Code in the terminal, and developers can pick only models from it. Each entry has two further fields. **Tier alias** makes Claude Code use that entry's model for a tier, as when a developer runs `--model haiku`. **Max effort** sets a ceiling, and developers can't raise that model's effort above it.